**Bringing Claude back to a support team's channel**

Marcus manages a customer support team whose Slack channel gets "Claude is disabled in this channel" on every mention. His agents have been pasting questions into other channels where Claude still answers, which scatters their work.

The fix is in Claude Tag's admin settings, and it takes an Owner or a Claude Tag admin. Marcus holds the Claude Tag admin role, and his organization has per-channel switches, so he does it himself:

1. He opens `claude.ai/admin-settings/claude-tag`.
2. Under **Claude's access**, he opens the **Channels** tab and selects the support channel.
3. On the **General** tab, he turns on **Enable Claude Tag in this channel**.

To confirm, he mentions Claude in the channel, and a reply shows the fix worked. This channel switch doesn't clear the separate notice about channels shared across Slack workspaces in an Enterprise Grid.